**Questions and Answers: The ToolUniverse Connector for Claude**

*How does an AI assistant reach ToolUniverse?*
It does so through the Model Context Protocol (MCP). The ToolUniverse bundle offered in the Claude marketplace exposes ToolUniverse capability via MCP, and its listing says that this enables AI assistants to perform complex scientific tasks.

*What is the thing being exposed?*
ToolUniverse is an ecosystem whose purpose is the creation of AI scientist systems. The Claude marketplace carries it as a plugin, the ToolUniverse connector, and the listing's headline description reads: "An ecosystem for democratizing AI scientists with 600+ scientific tools."

*Is ToolUniverse tied to one model?*
No. AI scientist systems can be created with it from any large language model (LLM), according to the listing.

*What do the 600+ tools consist of?*
The listing names four categories: machine learning models, datasets, APIs, and scientific packages. The figure of more than 600 is the total that ToolUniverse integrates across these categories.

*Which kinds of scientific work are the tools meant for?*
Three are named in the ToolUniverse listing: data analysis, knowledge retrieval, and experimental design.

*What does ToolUniverse add beyond collecting these resources?*
Its marketplace listing states that it standardizes how LLMs interact with tools. The standardized interaction and the integration of the models, datasets, APIs, and packages are the two functions attributed to ToolUniverse itself, while the marketplace bundle supplies the MCP access to that capability.